**Change requests from the queue, with the administrator's answers**

An administrator of a Claude Console organization triages these tickets. The tools are the Console and Claude Platform's Rate Limits API, whose Set Workspace Rate Limits endpoint needs Admin API credentials and isn't available on Claude Platform on AWS.

*Ticket 1: "Lower staging's limit for one model, once."* Either route works. In the Console, open the Rate limits page, select staging from the **Workspace** dropdown menu, and click **Edit** next to the model. The endpoint does the same job from code.

*Ticket 2: "Give the research workspace a daily ceiling."* Set `tokens_per_day` on the `model_group`, the rate limit group that the model counts against. The group's other settable types are `requests_per_minute`, `tokens_per_minute`, `input_tokens_per_minute`, `input_tokens_per_minute_cache_aware`, and `output_tokens_per_minute`.

*Ticket 3: "Restrict fast mode output for the demo workspace."* The type is `fast_otpm`, output tokens per minute, and its input counterpart is the cache-aware `fast_itpmca`. Both are set on a `model_group` and accepted where the list endpoints show them for our organization, so check a listing first.

*Ticket 4: "Double the whole organization's limit."* The Rate Limits API can't update organization-level limits. File a request for higher limits.

*Ticket 5: "The update script got a 400 on last year's project."* That workspace is archived, which returns 400. An invalid request does too, and a single invalid entry fails the request with nothing changed.

*Ticket 6: "Now it's a 404."* Either the workspace wasn't found, or `rate_limit_id` points to a group that this workspace can't use.